**`tools/list` and `resources/read` in MCP Apps**

`tools/list` and `resources/read` are the two MCP methods a host uses to find and load an MCP App, which is interactive UI that an MCP server renders inside a Claude conversation. The `tools/list` response carries a `_meta` object on each tool that has a UI, and the host discovers the UI from it. The host then calls `resources/read` with the `ui://` URI named there to get the HTML. Both are ordinary JSON-RPC requests, so a developer can send them with `curl` to a server on `localhost` and inspect the replies before connecting any host.